# When the key comes from a config file at startup

A point-of-sale system for cafés loads its settings from its own configuration store when it boots. The developer has been copying the Claude API key into the process environment just so that `Client::from_env()` will work, which feels roundabout.

The Anthropic Rust SDK (beta) lets the program configure the client directly. Begin with `ClientBuilder::from_env()`, chain the settings to apply, and end with `.build()?`:

```rust
use anthropic::ClientBuilder;

let client = ClientBuilder::from_env()
    .api_key("my-anthropic-api-key")
    .build()?;
```

The café system passes the key that it loaded to `.api_key()`. If a chain of shops routes traffic through its own gateway, the same builder takes the address with `.base_url("https://gateway.example.com")`. The resulting client sends requests in the usual way, through `client.messages().create(params).await?`. Minor SDK releases before version 1.0 can include breaking changes.